After his company tightened which programs may run, Tomasz, who administers Linux workstations for a game studio, hears that remote sessions in Claude Desktop have stopped connecting. The connection test says "The SSH program your organization configured can't be used". These machines connect through the app's built-in SSH client, and `sshClientPath` names the studio's SSH program.

On Windows or Linux with the built-in client, that test message means the device blocks the `ssh-keygen` located beside the program that `sshClientPath` names. The matching error card is "Ask your IT team to fix the configured SSH program". Tomasz opens **View details** on the card, finds the line beginning `ssh-keygen:`, and allows the program listed on that line to run.